**Should the upload button be switched on?**

A tool for architects lets users pick a Claude model and attach PDF drawings. Hannah hard-coded a list of models for which the PDF button is enabled, and she edits it whenever the choices change.

The Get a Model endpoint of the Claude Models API, `GET /v1/models/{model_id}`, reports this per model. Its example response has a `capabilities` object with eleven keys: `async_tools`, `batch`, `citations`, `code_execution`, `context_management`, `effort`, `image_input`, `pdf_input`, `server_tools`, `structured_outputs` and `thinking`. Each key holds a boolean named `supported`:

```json
"pdf_input": {
  "supported": true
}
```

Hannah requests the selected model, reads `capabilities.pdf_input.supported` and enables the button when the value is `true`. The same pattern works for photos with `capabilities.image_input.supported`, and for any other key in the list.